Even with `claude --safe-mode`, which disables customizations like skills and hooks, Anneliese's problem in Claude Code remains. She's a site reliability engineer and suspects a value in her settings files.

When a problem outlasts safe mode, or the settings look suspect, the test is a session with none of her own configuration. It has three ingredients. She starts from an empty directory. She sets the environment variable `CLAUDE_CONFIG_DIR` to a fresh directory that stands in for `~/.claude`. She passes `--setting-sources user`, which turns off project configuration such as `.claude/settings.json`, `CLAUDE.md`, and `.mcp.json`. From the empty directory in Bash or Zsh:

```bash
CLAUDE_CONFIG_DIR=~/claude-clean/config claude --setting-sources user
```

The session isn't completely bare. Managed settings continue to apply, and connectors still load if she logs in with a claude.ai account.